**Fields of a `compliance_review_case` object**

A `compliance_review_case` object describes one case that Anthropic sent about flagged messages. The Claude API's beta List Review Cases endpoint (`GET /v1/compliance/review/cases`) returns these objects in its `data` array. Each has eleven fields: `id`, `created_at`, `enforcement_action`, `enforcement_actions`, `organization_id`, `policy_categories`, `status`, `transcripts`, `type`, `updated_at` and `workspace_id`. The `type` value is always `"compliance_review_case"`. The singular `enforcement_action` is deprecated, and `enforcement_actions` should be used instead.